**Why an attachment can be missing from a Claude Tag Bundle's target list**

A Claude Tag Bundle may be attached to something that never shows up when its targets are listed through the Claude API. The reason is that a Bundle Target, the entry that represents an attachment, exists only for Slack channels and Slack workspaces the organization owns. Attachments to anything outside that set have no Bundle Target. This rule governs the beta List Bundle Targets endpoint, reached at `GET /v1/organizations/claude_tag/bundles/{bundle_id}/targets`.